A teammate pasted an eligibility list version ID into a chat, and Dmitri, who is on call, retyped it into his terminal to fetch the file. The Claude API answered with HTTP 404, and the body's `error.details.error_code` field read `eligibility_list_not_found`.

From the Download Eligibility List endpoint, this code means that no version of an eligibility list that the organization can read has the given ID. Dmitri should compare what he typed with the real ID, which has the form `elst_...`, and confirm that it names a version his organization can read.

A different 404 code, `eligibility_list_file_retired`, covers the case where a version's file has been retired. The endpoint, `GET /v1/user_profiles/eligibility_lists/{eligibility_list_id}/content`, is in beta (send `platform-efs-attestation-2026-11-05` in `anthropic-beta`), and only platforms approved by Anthropic for this can call it.